The Celigo plugin is listed in the Claude marketplace as a way to build integrations on the Celigo platform with AI. It contains 30 skills. Their subjects are flows, syncs, connections, exports/imports, mappings, scripts, settings forms, B2B/EDI, AI agents, APIs, topics, file storage, integrations, templates, access control, and troubleshooting. Among the named skills are building-apis, building-b2b, building-flows, building-mcp-servers, building-syncs and building-tools, each aimed at one kind of Celigo resource.